**Why not just require approval on every tool and be done with it?**

Claude Managed Agents (beta) gives you three per-tool choices through `permission_policy`, and the recommendation is to mix them. `always_allow` lets the server allow the call. `always_ask` holds the call until you approve it. `auto` has the server evaluate the call and then allow it, deny it, or pause it for your approval.

Put `auto` on most tools, since a person cannot approve every call in a long run. Choose `always_ask` in its place in two cases: the tool makes changes outside the sandbox that you cannot undo, or the tool should not run on the strength of relayed end-user text or text in a tool result alone.